Only two of the three networking settings on a `limited` Claude Managed Agents (beta) environment widen what sandbox code can reach. Naming specific hosts, which then accept any request apart from Go's module services, is the job of `allowed_hosts`. Opening the package manager hosts as a group is the job of `allow_package_managers`. The setting that gives sandbox code no additional host is `allow_mcp_servers`.